**Reference: the tools of the MindMeister MCP server**

The MindMeister MCP server connects a MindMeister mind map workspace to an AI assistant. It provides 24 tools, and every name begins with the prefix `mm_`, followed by the kind of object and then the action.

*Maps.* This is the largest family, with eight tools: `mm_maps_create`, `mm_maps_create_from_template`, `mm_maps_delete`, `mm_maps_duplicate`, `mm_maps_export`, `mm_maps_get`, `mm_maps_list` and `mm_maps_move`.

*Changes.* A single tool, `mm_changes_apply`, has a name that falls outside the map family.

*Folders.* Five tools manage folders: `mm_folders_create`, `mm_folders_delete`, `mm_folders_list`, `mm_folders_move` and `mm_folders_rename`.

*Attachments.* Three tools handle attachments: `mm_attachments_upload`, `mm_attachments_list` and `mm_attachments_delete`.

*Images.* Images have four tools of their own, separate from attachments: `mm_images_upload`, `mm_images_list`, `mm_images_update` and `mm_images_delete`.

*Share links.* Two tools cover links for sharing, `mm_share_links_create` and `mm_share_links_delete`.

*Collaborators.* One tool, `mm_collaborators_list`, lists collaborators.

Some patterns make the set easier to remember. A tool ending in `_list` exists for maps, folders, attachments, images and collaborators. A tool ending in `_delete` exists for maps, folders, attachments, images and share links. Creation is named `create` for maps, folders and share links, while attachments and images are added with `upload`. Only maps and folders have a tool ending in `_move`.